**MCP enhancement skills**

MCP enhancement, the third skill category in Anthropic's "The Complete Guide to Building Skills for Claude," means workflow guidance that enhances the tool access an MCP server provides. Such a skill coordinates multiple MCP calls in sequence, embeds domain expertise, provides context users would otherwise need to specify, and includes error handling for common MCP issues. Sentry's sentry-code-review skill is the real example the guide cites; it works on bugs in GitHub Pull Requests using Sentry's error monitoring data.